An IT consultant named Ravi supports several clients that use Claude. One of them asks whether he can build a small tool that reads the labels attached to their Claude projects, and he needs to know whether that's available to them before he quotes the work.

The feature he'd use is the Admin API for project tags, and its Get Project Tags endpoint, `GET /v1/organizations/apps/projects/{claude_project_id}/tags`, is the part that reads a project's tags. Two conditions shape his answer. The API is in beta, and it is offered to eligible Claude Enterprise organizations. So Ravi's first step is to confirm that the client is a Claude Enterprise organization and that it is eligible. If the organization doesn't have access to project tags, requests to the endpoint return `404`.